Two roommates from the same law school are heading to different jurisdictions after graduation. Comparing notes, they find that their exams do not seem to match, and each suspects the other has misread something.

Both may be right. According to the `bar-prep-questions` skill in the law-student plugin of Anthropic's claude-for-legal repository, "The bar exam is in transition." As of the July 2026 administration, the NextGen Bar Exam, developed by the NCBE, had launched in some jurisdictions, while others continued to administer the traditional Uniform Bar Exam (UBE), which consists of the MBE, the MEE and the MPT. The skill treats state-specific exams, such as those of California, Louisiana and Puerto Rico, as a separate category. For that reason it tells Claude not to assume a subject list, and each roommate needs to confirm which of the three kinds applies.